A platform engineer finds that an access token her team used for an MCP tunnel has been revoked, and her only inventory is a spreadsheet of token nicknames. She wants to find out which entry was pulled.

The Claude Compliance API activity feed logs this event. A `tunnel_token_revoked` activity records that an access token for MCP tunnels was revoked, and she can filter for it:

```http
GET /v1/compliance/activities?activity_types[]=tunnel_token_revoked
```

Each activity in `data` has a required `token_id`. It may also have `token_name`, the name that the administrator gave the token at creation, if any. That name is what she can match against her spreadsheet. Because `token_name` is optional and nullable, an unnamed token can't be matched that way, so she should also store `token_id` in her inventory and use it as the key.